**Q: I made a memory store for my Claude Managed Agents setup on Amazon Bedrock and now I want to edit it. Do I have to delete it and start over?**

No, you can edit it in place. The beta Update a Memory Store endpoint on Amazon Bedrock is `POST /anthropic/v1/memory_stores/{memory_store_id}`, where the path holds the ID of the store you already have. The JSON body accepts three parameters, `name`, `description` and `metadata`. Every one of them is optional.

A body that touches all three could look like this:

```json
{
  "name": "Team Notes",
  "description": "Shared project context.",
  "metadata": {"team": "support"}
}
```

One limit to know: a store that has been archived can't be updated, and the call comes back with HTTP 400.